**Which file holds which setting in anthropics/financial-services**

User-specific configuration in the anthropics/financial-services repository belongs in gitignored files that match `*.local.md`. Category definitions for MCP (Model Context Protocol) that every plugin shares have their canonical version in `mcp-categories.json`. A plugin's name, description, version and component discovery settings are recorded in `plugin.json`. Registering all of the plugins, each with its source path, is the role of the marketplace manifest, `marketplace.json`.